**Q: A colleague swears Skip all approvals stops the site prompts in Claude in Chrome. On my machine, Claude Desktop 20.3155 on third-party (3P), it doesn't. Who's right?**

A: You may both be, since the behavior varies by version. In Claude Desktop 20.3155 on 3P, Claude asks before using a site through Claude in Chrome, Anthropic's browser extension, even in a **Skip all approvals** task, unless you turn on **Skip all approvals in Chrome**. In Claude Desktop 20.24353.0 or later, a **Skip all approvals** task uses most sites without asking, which may be what your colleague sees.

In every mode, Claude asks before each action on a site that Anthropic rates as high-risk and can't use a site your admin blocks.